**Question:** Web fetch `url_sources` in the Claude Messages API: what do the four filter types mean, and can `tools` be plain strings?

**Answer:** Plain strings don't fit. On `web_fetch_20250910`, `url_sources` decides which sources supply URLs the tool may fetch, and each filter is an object with a `type`:

- `"all"`: the source contributes in full.
- `"none"`: the source contributes nothing.
- `"only"`: only the named tools' results contribute.
- `"except"`: every result but the named tools' contributes.

The `"only"` and `"except"` variants carry a `tools` array of tool references, each an object with `type: "tool_reference"` and a `name` string. All four variants work for `client_tool_results` and `server_tool_results`, while `user_input` takes just `"all"` or `"none"`. This `url_sources` value excludes `web_search` results:

```json
{
  "server_tool_results": {
    "type": "except",
    "tools": [{"type": "tool_reference", "name": "web_search"}]
  }
}
```